After a reorganization at a shipping company, the department-level plugin report shows several rows with blank team labels, and the spreadsheet merges them into one. The administrator had keyed everything on display names.

The report comes from the Claude API's beta Get Plugin Usage endpoint, `GET /v1/organizations/analytics/plugins`, grouped with `group_by[]=rbac_group_id` and called with a `read:analytics` key. Only requests grouped this way include `rbac_group_id`, a tagged RBAC group identifier of the form `rbac_group_...` that matches the spend-limits API spelling. Beside it, `rbac_group_name` gives the display name when name resolution is available. That name is null if the group was deleted or its name could not be resolved.

The fix is to key on `rbac_group_id`, which remains stable. Group rows can sum above organization totals, since a user counts toward every group held during each covered UTC day.